**OSC 52 and Claude Code clipboard copy**

OSC 52 escape sequences are the fallback Claude Code uses to copy a selection to your clipboard over SSH in fullscreen rendering, a research-preview mode of the CLI. Some terminals block OSC 52 by default. iTerm2 blocks it until you turn on Settings → General → Selection → Applications in terminal may access clipboard. Running `/terminal-setup` in iTerm2 enables that option for you.